When a hook has to keep running whatever users do to their own configuration, an administrator of Claude Desktop on 3P should put it in Claude Code managed settings. Hooks delivered there are unaffected when a user sets `disableAllHooks`. The alternative route for reaching all users is a plugin. Both routes cover the same places (tasks, chats, and local Code sessions), so the deciding question is whether users must be kept from disabling or altering the hook.